`api_key_requester_unconfirmed` and `sandbox_egress_restricted` are two error codes specific to Remove User (`DELETE /v1/organizations/users/{user_id}`), the beta Claude API endpoint that removes a member from an organization. Both are returned with HTTP status 403, and each shows up as the value of `error.details.error_code` in the response body. The endpoint may also return the general HTTP errors shared by all methods.